**Calling a URL from a Claude Code hook instead of running a shell command**

When the logic for a Claude Code hook lives behind a URL, the hook does not need to launch a shell command to reach it. On February 28, 2026, Claude Code 2.1.63 introduced hooks that can POST JSON to a URL and get JSON back. JSON is the format in both directions. These are called HTTP hooks.